Crash dumps from a smart thermostat fleet often reach 500k tokens, and in early April 2026 the firmware team's analyzer was sending them to Claude Sonnet 4 with the `context-1m-2025-08-07` beta header. The lead wanted to know how long that arrangement would last.

It had a fixed end. The 1M token context window remained in beta for Claude Sonnet 4.5 and Claude Sonnet 4 as of March 13, 2026, and on March 30, 2026 Anthropic announced that this beta would retire on April 30, 2026. After that date, the header would have no effect on those two models, and requests exceeding the standard 200k-token context window would return an error.

The migration path was Claude Sonnet 4.6 or Claude Opus 4.6. Both supported the full 1M token context window at standard pricing with no beta header required.